**Design note: where an effort comparison can run**

Our service calls Claude on several routes, and we want a repeatable comparison of effort levels for each. Effort is the Claude API control over how many tokens Claude spends on a response, and a comparison sends one prompt at each level and records tokens and time. This note records the coverage Anthropic states for its effort comparison example.

**Platforms.** The status is stable on all seven listed platforms:

- Claude API
- Amazon Bedrock
- Amazon Bedrock (bedrock-runtime)
- Claude Platform on AWS
- Claude Models on Google Cloud (Anthropic managed)
- Claude Models on Google Cloud (Google managed)
- Microsoft Foundry

The example is also marked as eligible for ZDR, with restrictions that apply to Covered Models.

**Models, grouped by family.**

- Fable: claude-fable-5-2, claude-fable-5-1, claude-fable-5
- Mythos: claude-mythos-5-2, claude-mythos-5-1, claude-mythos-5, claude-mythos-preview
- Opus: claude-opus-5-6, claude-opus-5-5, claude-opus-5, claude-opus-4-8, claude-opus-4-7, claude-opus-4-6, claude-opus-4-5-20251101
- Sonnet: claude-sonnet-5-6, claude-sonnet-5-5, claude-sonnet-5, claude-sonnet-4-6
- Haiku: claude-haiku-5-5

**Consequences for our design.** Every model has its own effort calibration, so results are stored per model and a new comparison runs whenever we adopt one. The list of levels is configured per model too. The full set is `low`, `medium`, `high`, `xhigh` and `max`, but models differ in which they offer, and the harness omits any level a model lacks.

Published reference numbers serve only as orientation. Anthropic's three runs on Claude Opus 5.5 ranged from 468–495 output tokens at `low` to 3,352–6,835 at `max`, and counts for our prompts and models will be our own to measure.